**Q: Isn't prompt evaluation just reading Claude's answers and judging whether they look right?**

No. Prompt evaluation means automated testing that gives you objective metrics on whether a prompt for Claude is actually effective. Its whole purpose is measurement. If you skim a few responses and form an impression, you are still guessing about how well the prompt works, and evaluation exists to replace that guess with data. Reviewing outputs for errors is one of the things that evaluation lets you do, alongside testing against expected answers and comparing prompt versions, but the defining features are that the testing is automated and the results are objective.